An AI agent working with Informatica's IDMC may want to read what a dataset contains, get column-level insights, or run queries against MDM golden records, the mastered entities of master data management. Direct access to all three, across IDMC, is what the Informatica Data Exploration MCP server provides; it is a plugin in the Claude marketplace on claude.com.